**Archiving a Managed Agents agent on Bedrock: can I refer to it by its name, like "My First Agent"?**

Use the ID. The beta Archive Agent endpoint on Amazon Bedrock, `POST /anthropic/v1/agents/{agent_id}/archive`, has exactly one path parameter, `agent_id`. It is a string holding the unique identifier of the agent you want to archive. On a Claude Managed Agents agent object, `id` and `name` are separate fields: Anthropic's sample agent has the `name` "My First Agent" and the `id` `agent_011CZkYpogX7uDKUyvBTophP`. For that agent, the path would read:

```
/anthropic/v1/agents/agent_011CZkYpogX7uDKUyvBTophP/archive
```

No other path parameter exists for this call.